**`async()` changes the return type of `messages().create(params)`**

`async()` switches a call on the Anthropic Java SDK's default client from synchronous to asynchronous execution. Without it, `client.messages().create(params)` returns a `Message`. With it, the result is a `CompletableFuture<Message>`. On Java 9 or later, canceling that future also aborts the underlying HTTP request and stops any retries.

```java
AnthropicClient client = AnthropicOkHttpClient.fromEnv();

MessageCreateParams params = MessageCreateParams.builder()
    .maxTokens(1024L)
    .addUserMessage("Hello, Claude")
    .model(Model.CLAUDE_OPUS_5_6)
    .build();

CompletableFuture<Message> message = client.async().messages().create(params);
```